Some people want to create a Claude Team plan while holding on to their own Pro, Max, or Ultra subscription. They can opt out of having the personal subscription cancelled, and the moment to do so is during the upgrade itself. In the team-creation flow, they check the box labeled "Keep your personal account separate".